**Event types list in the MCP Inspector's Events tab**

**Event types** is the part of the Events tab in the MCP Inspector web client that displays the result of `events/list`. Each type appears with its description and the delivery modes it supports. Types that were excluded because of invalid `x-mcp-header` annotations are still listed, along with the reason. The Events tab exists only on a modern-era connection to an MCP server that declares the `io.modelcontextprotocol/events` extension.